Two models take turns in a debate-prep tool: Claude Mythos 5.2 builds an argument, Claude Opus 5.6 attacks it, and Mythos 5.2 responds. The developer assumed each side would see the other's reasoning, which is carried in thinking blocks resent to the Claude API.

Only one direction works. Opus 5.6 reads blocks from Claude Fable 5.2 and Mythos 5.2, so it sees how the argument was built. Fable 5.2 and Mythos 5.2 can't read Opus 5.6's blocks, which no model other than Opus 5.6 reads. On the rebuttal turn, the API drops them without an error and doesn't bill them.

The version matters too. Opus 5.6 can't read blocks from Claude Fable 5.1, Mythos 5.1, Fable 5, or Mythos 5, so swapping an older model into the first role cuts off both directions. Keep one shared history and send it whole each turn.